**Glossary: global, multi-region and regional endpoints for Claude**

**Partner-operated cloud platform.** A platform where the cloud provider invoices you for Claude usage. Amazon Bedrock and Claude Models on Google Cloud (Google managed) belong here. Their official prices are at aws.amazon.com/bedrock/pricing/ and cloud.google.com/vertex-ai/generative-ai/pricing#claude-models. Claude Platform on AWS and Claude in Microsoft Foundry are a different category: Anthropic operates them, and billing goes through a marketplace.

The endpoint terms below apply to the two partner-operated platforms, starting with Claude Sonnet 4.5, Claude Haiku 4.5 and Claude Opus 4.5.

**Global endpoint.** The baseline against which the endpoint premium is measured. Both platforms offer it. On Bedrock it routes requests dynamically for maximum availability.

**Multi-region endpoint.** An option on Claude Models on Google Cloud (Google managed) that routes dynamically but stays within a geographic area. Its price is 10 percent above the global endpoint. Bedrock's two endpoint types are global and regional.

**Regional endpoint.** On Bedrock, an endpoint with guaranteed data routing through specific geographic regions. Claude Models on Google Cloud (Google managed) offers regional endpoints for Claude Sonnet 4.6 and earlier models. On either platform the premium over global is 10 percent.

**First-party Claude API.** Anthropic's own API, which is global by default. It has its own data residency options with their own pricing, separate from the regional and multi-region endpoints that the two partners sell.

| Platform | No premium | 10 percent premium |
| --- | --- | --- |
| Amazon Bedrock | Global | Regional |
| Claude Models on Google Cloud (Google managed) | Global | Multi-region; regional (Claude Sonnet 4.6 and earlier models) |